Next year's roadmap for a subtitle-translation service has an empty box: "move off Claude Sonnet 5.5 by ___". Emeka has been guessing at the date from how far apart earlier models were released.

He can replace the guess with a published commitment. Claude Platform's Model deprecations page lists retirement commitments for Claude models, at https://platform.claude.com/docs/en/about-claude/model-deprecations.

For Claude Sonnet 5.5 (`claude-sonnet-5-5`), released September 28, 2026, retirement comes not sooner than September 28, 2027. The wording matters: that date is the earliest point at which retirement can happen, so Emeka should record it as a lower bound and not as a fixed shutdown day. The model's status is Active (legacy), meaning it is still available, although developers should consider migrating to Claude Sonnet 5.6, the current Sonnet model. Emeka links the deprecations page beside the roadmap box so that the team plans from it.